**Decision guide: is it time to hill-climb, and on which number?**

Two questions tell you whether the `/claude-api hillclimb` command is the right next move for a Claude-powered app. The command opens a workflow that improves the app in repeated rounds, each measured against the same eval (a set of scored test cases).

**Can you already measure the app?**

Hill-climbing begins at the point where eval-building ends. It takes for granted that a measurement exists, and its job is to move a number on that fixed eval.

- If you have no eval yet, building one comes first.
- If you have an eval and want a better result on it, hill-climbing fits.

**Which number do you want to move?**

| Your situation | Goal for the loop |
|---|---|
| Answers are not good enough | Raise the quality score |
| Answers are good, but the app is too expensive to run | Lower cost while quality holds |
| Answers are good, but responses are too slow | Lower latency while quality holds |

A higher quality score is the usual target. Cost and latency reductions are just as often the aim, and they carry a condition: quality has to hold while the other number falls.

**What you are committing to**

The procedure is the same for every goal in the table. You run the eval, read the failures, change something in the codebase, and run the eval again. That cycle repeats until one of two things happens: the score stops moving, or the budget runs out.